**Environments API, Skills API, Files API: what takes their place on Bedrock**

The environments API, the Skills API and the Files API are three resource APIs that Claude Managed Agents offers on the Claude API but not in its beta on Amazon Bedrock. Each has a replacement. In place of an environment resource, a session's environment ID holds an Amazon Resource Name (ARN) that selects the sandbox. Skills become folders, and a new session names its files and folders. Both are located in the sandbox or, when the session uses Amazon Bedrock AgentCore Runtime, in Amazon S3.